# Comparison: Carvana's homegrown Slack bots and Claude Tag

Before adopting Claude Tag, an AI agent that works in Slack, the online car retailer Carvana built two Slack bots of its own: a homegrown agent loop, and later the Claude Agent SDK wrapped in a Slack app. Anthropic's case study on Carvana contrasts them with Claude Tag.

| Topic | Homegrown bots | Claude Tag |
|---|---|---|
| Upkeep | A small team maintained them on top of its real work | Anthropic provides hosting, authentication and infrastructure |
| Data access | Adding services while preserving team-specific permissions required significant extra work | One connection to the cloud data warehouse, plus separate scoped identities for individual teams |
| Wholesale platform team | Declined to adopt them | Went all in and relies on it in production |

**Access.** Alex Devkar, SVP of Engineering and Analytics at Carvana, described the difference this way: "Claude Tag gives us the flexibility to provide teams with access to the data they need while maintaining appropriate controls. Previously, we would have had to build and maintain those protections ourselves."

**Adoption.** The wholesale platform team had stayed away from the old bots because it did not know how long they would be supported, or whether another migration would soon follow. Devkar explained that the team adopted Claude Tag with confidence after seeing that it had the capabilities and controls the team needed.

**Outcome for that team.** According to the case study, the wholesale platform team's time to reach an answer dropped by 65%. Claude Tag achieved this by going through tickets, build history and code, a search that an engineer had previously done more manually.